**My OAuth library has a `private_key_jwt` mode: I give it a private key and it puts my client ID and the endpoint URL into the JWT. Just switch that on for Claude Platform OAuth?**

That mode produces the wrong token. Claude Platform OAuth (beta) uses a variation of `private_key_jwt` (RFC 7523), and the client assertion, the JWT that proves your app's identity, differs in three ways:

1. Your identity provider issues and signs it. Your app doesn't.
2. `iss` is the identity provider's issuer URL, exactly as registered through Workload Identity Federation.
3. `aud` holds exactly one value, your app's configured audience. The client ID and the full endpoint URL are both wrong there.

Obtain the JWT from your identity provider and pass it as `client_assertion`. `auth.claude.com` checks it against the keys registered for that issuer and your app's settings.